**A chart series that vanishes in November**

*Our dashboard plots Claude Enterprise Analytics API cost by `model`. There's a series called "no-model" in October 2026, and it stops on November 1. Did that charge go away?*

The end of that series reflects a change of label. In cost or usage reports grouped by `model`, rows with no attributed model, such as code execution, have `model: null`. Before November 1, 2026 (UTC), some of those rows have the string `"no-model"` instead. Both mean the same thing, so merge them into one series. In Python:

```python
def model_label(model):
    if model is None or model == "no-model":
        return "unattributed"
    return model
```

Only some earlier rows use `"no-model"`, so check for both values whatever the date.